**Why did input tokens rise after a model upgrade?**

*We moved from Claude Opus 4.6 to Claude Opus 4.7 and kept the same `text_editor_20250728` definition. I thought the tool's overhead was fixed per tool version. Does it change with the model?*

It does. The extra input tokens that the text editor tool adds on top of a request's base tokens depend on the model as well as the tool version. For `text_editor_20250728` there are two figures:

| Models | Additional input tokens |
| --- | --- |
| Claude 4.7 and later models, and Claude Mythos Preview | 974 |
| Claude 4.6 and earlier models | 745 |

Your move crossed that boundary. The same tool definition added 745 input tokens on Claude Opus 4.6 and adds 974 on Claude Opus 4.7, a difference of 229 tokens per request.